Fetched article text in a Claude Messages API stream is already present in the event that opens its block. A client reads it from the `content_block_start` event, under `source.data` of the nested `document`. To tell which web fetch call produced it, compare the block's `tool_use_id` with the `id` of the earlier `server_tool_use` block, here `srvtoolu_xyz789`. The block carrying both is `web_fetch_tool_result`:

```json
{
  "type": "web_fetch_tool_result",
  "tool_use_id": "srvtoolu_xyz789",
  "content": {
    "type": "web_fetch_result",
    "url": "https://example.com/article",
    "content": {
      "type": "document",
      "source": {"type": "text", "media_type": "text/plain", "data": "Article content..."}
    }
  }
}
```